Which identity does a PHP fleet-maintenance dashboard use when its code is only `new Client()`? Its server has workload identity federation variables set and also a saved profile on disk, and after an upgrade the requests authenticate differently.

In v1 of the Anthropic PHP SDK for the Claude API (API version `2026-10-21`), an `Anthropic\Client` given no credential takes the first of these that is set:

1. `ANTHROPIC_API_KEY`
2. `ANTHROPIC_AUTH_TOKEN`
3. the profile named by `ANTHROPIC_PROFILE`
4. the workload identity federation variables
5. the active profile on disk, meaning the one the `active_config` file names, or `default` otherwise

Earlier versions ranked the active profile ahead of the federation variables, so the dashboard has switched to federation. They also used no profile when `active_config` was absent. To keep using the saved profile, set `ANTHROPIC_PROFILE` to its name and leave the first two variables unset.